The web team at a publishing house installs half its dependencies from a private package registry. Claude can't test its pull request fixes without a login, and Mei is tempted to hand over her own all-access token.

PR Steward, which pushes those fixes, gets credentials from a Claude Tag bundle, a place to keep logins such as this one. Mei sets up Claude Tag, creates a bundle that holds the registry login, and turns on the bundle for PR Steward. In a self-hosted environment, using a bundle also requires a self-hosted Agent Proxy.

Her broad token is the wrong choice. PR Steward works unattended and reads pull request text that other people write, and that text could steer how it uses a credential. Mei limits the login to the hosts and permissions that building and testing the code needs.